The dateless format is the model ID scheme that the Claude API uses starting with the Claude 4.6 generation:

```text
claude-{name}-{major}[-{minor}]
```

It joins the model name, the major version and an optional minor version with hyphens, and it carries no snapshot date. The square brackets mark the minor segment as optional. IDs written in this format include `claude-sonnet-4-6`, `claude-opus-4-6`, `claude-opus-4-7` and `claude-opus-4-8`.